To start every session with nothing on offer, the developer of a workflow automation agent marks all entries in `tools` with `defer_loading: true`. The Messages API rejects the request with a 400 error.

Claude Platform expects at least one non-deferred tool in `tools`, meaning one offered from the start. A tool search tool counts as non-deferred. When every tool is deferred, the request fails unless two conditions both hold: it sends the `inline-tools-2026-09-15` beta header, and `messages` holds a `tool_addition` block.

Even then there is a price. The first tool defined by value, with its full definition inside a `role: "system"` message, costs one full prompt cache miss. Leaving one tool non-deferred avoids both the error and that miss. The beta runs on models that support mid-conversation system messages, such as `claude-opus-5-6`.